An investing club's Python notebook scrapes two share prices with fragile page parsers, then passes them to Claude for a valuation comparison. The parsers break whenever a site changes its layout.

One Messages API call with the web search tool can replace them. Version `web_search_20260318` includes dynamic filtering, in which Claude runs code to keep only relevant search results. It is available with Claude 4.6 and later models and Claude Mythos Preview, which covers Claude Opus 5.6. The tool entry needs just a `type` and a `name`, and the API provisions the code execution itself. With the Anthropic Python SDK:

```python
client = anthropic.Anthropic()

response = client.messages.create(
    model="claude-opus-5-6",
    max_tokens=4096,
    messages=[
        {
            "role": "user",
            "content": "Search for the current prices of AAPL and GOOGL, then calculate which has a better P/E ratio.",
        }
    ],
    tools=[{"type": "web_search_20260318", "name": "web_search"}],
)
print(response)
```